When an employee has single sign-on (SSO) access but has not become a member of the company's Claude or Claude Console organization, the provisioning mode may still be at its default. In that mode, joining requires a manual invitation from someone who is already a member, and SSO access alone adds nobody. Removals, role changes and seat type changes are also done manually in settings. The name of this default mode is Invite only.